**Four groups of features in the Anthropic managed offering**

Claude Models on Google Cloud (Anthropic managed) is the Claude API, operated by Anthropic and reached through a Google Cloud project. Its features divide into these groups:

* Messages API features: model capabilities, tools, context management, files and skills
* Claude Managed Agents
* Claude Code, used with a Google Cloud project
* Administration and compliance

The Models API is also available. For a feature that is listed neither as available nor as unsupported, the Anthropic account representative can say whether it's offered.